The re-check of previously seen events in an Access Transparency log verification run (beta, Compliance API) covers only what the run actually reads. That step confirms an event still has the index and leaf bytes it had when first verified. If a run re-reads just the recent part of the Activity Feed, older events get no re-check from it. To cover those older events, take the copies you kept at the end of earlier runs and verify them again.